Hoping for shorter retention of conversation history or different compliance coverage by running tools on your own hosts? In Claude Managed Agents (beta), a self-hosted sandbox changes neither; both match what a cloud environment gets. Tool results must travel to the model, so they and the conversation history always pass to the Managed Agents service that Anthropic operates.